Access Transparency records Anthropic personnel access to the data it covers, and two steps in Enterprise Frontier Safeguards (EFS, beta) setup on Claude Platform on AWS can turn it on permanently. One is attaching a customer-managed key; the other is using customer-owned storage. Of the setup steps, only the key is optional. Choosing to attach it has one more consequence: some features are turned off.